Planning season has arrived at a property-management company, and the engineering manager needs to know how long the tenant-email sorter can keep running on its present model before someone has to swap it. The sorter calls Claude Haiku 4.5, and a spreadsheet column labeled "must replace by" sits empty.

Anthropic's commitment for Claude Haiku 4.5 is that retirement will come no sooner than October 15, 2026. That date is a floor: it marks the earliest point at which the model could be retired, and it is not an announced shutdown day. The manager should enter it as "not before October 15, 2026" and schedule the move with that earliest date in mind. Because Claude Haiku 4.5 already has the status Active (legacy), the natural destination to evaluate is Claude Haiku 5.5, the current Haiku model.